# How to lay out an entry for `claude-code/workflows/`

The `claude-code/workflows/` directory of the GitHub repository anthropics/claude-code-playground collects complete personal setups for Claude Code. An entry there meets a short list of structural expectations, which the steps below take in turn.

1. **Give the entry its own folder.** The directory is organized with one folder for each person or each workflow. The path takes a form such as:

   ```
   workflows/<name>/
   ```

   Here `<name>` stands for the person or workflow that the folder covers.

2. **Follow the template.** Every workflow entry follows the repository's `_template/README.md`. The same template governs the other kinds of setup under `claude-code/`, which are `hooks/`, `claude-md/`, `settings/` and `mods/`.

3. **Follow the pre-flight checklist.** The README for `claude-code/` says that every entry follows this checklist as well as the template. It is stored at `_template/PREFLIGHT.md`.

4. **Make the folder self-sufficient.** The README for the workflows directory says that each entry "should be runnable or at least reproducible from the folder alone." That wording sets two levels. Runnable is the higher one, and reproducible is the minimum. At either level the test applies to the folder by itself, so whatever a reader needs in order to run or recreate the setup belongs inside it.